Lena, a computer science student, wants her program to react only when someone joins a video call. She writes a class with that one callback, and the compiler rejects it with "invalid new-expression of abstract class type".

She has implemented only part of a Zoom Meeting SDK event listener interface. According to the Meeting SDK Linux reference in the partner-built Zoom plugin (anthropics/knowledge-work-plugins), these interfaces have many pure virtual methods, and a listener class must implement all of them or compilation fails with that error. Empty bodies are acceptable, as in these lines from the reference's participants listener:

```cpp
void onUserLeft(IList<unsigned int>* lstUserID, const zchar_t* strUserList) override {}
void onLowOrRaiseHandStatusChanged(bool bLow, unsigned int userid) override {}
```

The complete interface definition is in the SDK header. Lena opens it, compares its methods with her class and adds an override for every one that is missing.